# Quarter-by-Quarter Calendar of Earliest Retirements for Active Claude Models

A team that plans in quarters can sort the Active Claude models by their tentative retirement dates. Each date below is a "not sooner than" date for Anthropic-operated platforms. It marks the earliest point at which the model could retire and is not a scheduled shutdown. None of these models has a deprecation date.

**Fourth quarter of 2026.** `claude-haiku-4-5-20251001` has the earliest date of any Active model, October 15, 2026.

**First quarter of 2027.** Both 4.6 models fall in February: `claude-opus-4-6` on the 5th and `claude-sonnet-4-6` on the 17th.

**Second quarter of 2027.** `claude-opus-4-7` is dated April 16 and `claude-opus-4-8` May 28, which completes the Claude 4 generation. June holds `claude-fable-5` and `claude-mythos-5` on the 9th and `claude-sonnet-5` on the 30th.

**Third quarter of 2027.** `claude-opus-5` opens the quarter on July 24. September has three dates: the 1st for `claude-fable-5-1` and `claude-mythos-5-1`, the 22nd for `claude-opus-5-5`, and the 28th for `claude-sonnet-5-5`.

**Fourth quarter of 2027.** `claude-haiku-5-5` is dated October 7, and `claude-fable-5-2` and `claude-mythos-5-2` share November 9. The calendar ends on December 21 with `claude-opus-5-6` and `claude-sonnet-5-6`, the latest dates listed.

As an example of using the calendar, consider a service meant to run unchanged through the end of August 2027. Only models dated September 1, 2027 or later have an earliest retirement beyond that window: the 5.1 and 5.2 Fable and Mythos models, the three 5.5 models and the two 5.6 models. Deployments on partner-operated platforms such as Amazon Bedrock need that partner's schedule instead.